Supplying `version` is the recommended default when updating an agent in Claude Managed Agents with `POST /v1/agents/{id}`, and it suits interactive callers. The value must be 1 or greater. The API compares it with the agent's current version and answers 409 on a mismatch. That rejection does not depend on the content: a body whose fields already equal the stored values still fails if its `version` is stale. The remedy is to re-read the agent and retry.

```json
{"version": 2, "name": "support-agent"}
```